Most of an online bookstore's infrastructure sits with one cloud vendor, and the team wants its recommendation agent's model calls to go through that vendor as well. They are comparing hosted Claude Managed Agents with running the server themselves.

Choice of inference provider settles the comparison, because only self-hosted Claude Managed Agents has it. This optional feature lets the server send model calls to one of three kinds of destination: the Claude API, a cloud provider, or your own model gateway. The bookstore would pick the cloud provider. Application code carries over well, since a self-hosted server uses the hosted service's routes, event stream and error format, and the SDK works with both. The choice has consequences to check first: features such as web tools and fast mode depend on the inference provider. Access to self-hosting is requested through your Anthropic account team.